A copywriting tool works with two instruction files. Each customer uploads a brand voice guide and expects Claude to follow it. The company running the tool also keeps house rules in a file that only it can edit, and revises them now and then. The developer wonders where each belongs in Claude API requests.

The brand voice guide can go in a user message, because the user expects Claude to follow it. The house rules are controlled only by the operator, so they can go in a `role: "system"` message on a model that accepts system messages.

The house rules are loaded once. When they change, the updated version is appended as a further system message, and the earlier one stays untouched. On models with preserved thinking, such as Claude Haiku 5.5, rewording or deleting the earlier message would make the thinking after it invalid.